`Anthropic.AuthenticationError`, `Anthropic.BadRequestError` and `Anthropic.RateLimitError` each correspond to one kind of failure in the Claude TypeScript SDK. The first signals an invalid API key. The second signals a bad request. The third signals rate limiting, and the response to it is to retry later. A `catch (error)` block around a Claude API call separates them like this:

```typescript
if (error instanceof Anthropic.AuthenticationError) {
  console.error("Invalid API key");
} else if (error instanceof Anthropic.BadRequestError) {
  console.error("Bad request:", error.message);
} else if (error instanceof Anthropic.RateLimitError) {
  console.error("Rate limited - retry later");
}
```